The pasted example is one of three moves in describing a Claude Skill for Claude to create, alongside naming the format and setting the tone. It should be a real output that the user was happy with, and one is what is called for. Such an example tells Claude more about the user's quality bar than any description of that bar does.